**Are all 403s in a `limited` sandbox the same problem?**

I've read that allowlist changes don't fix 403 errors in Claude Managed Agents (beta) `limited` cloud sandboxes, so I stopped looking at network settings. This one, though, names a host and says it's blocked.

**Answer:** That rule covers only the Claude API's sandbox-restriction errors, such as `Access restricted by network policy. Contact IT Administrator.` or messages starting with `Requests sent from a sandbox with restricted network access are not allowed to use this endpoint.` Those come from the Claude API and are fixed by moving the call out of the sandbox. A 403 that names a blocked host is a different error. For it, check which hosts the environment's networking configuration allows, the list set in `allowed_hosts` (`allowedHosts` in Java and PHP, `AllowedHosts` in C# and Go).